**Windows startup and the kernel32 call**

Windows startup in Claude Code was improved in version 2.1.221, released August 4, 2026. Process creation times began to be read through a native kernel32 call instead of by spawning PowerShell. As a result, endpoint security tools that gate `powershell.exe` no longer prompt for this step.